**`zodOutputFormat(zodObject)`**

`zodOutputFormat(zodObject)` is the Anthropic TypeScript SDK helper that creates a JSON schema output format from a Zod schema, for structured JSON outputs from Claude. Zod also handles the reply: the response is validated and parsed using Zod. The helper is imported from `@anthropic-ai/sdk/helpers/zod`, and its result goes in `output_config.format` of `client.messages.parse()`.

```ts
import { zodOutputFormat } from '@anthropic-ai/sdk/helpers/zod';
import { z } from 'zod/v4';

const NumbersResponse = z.object({ primes: z.array(z.number()) });
const format = zodOutputFormat(NumbersResponse);
```